**Putting a person's yes or no into a Managed Agents session from Ruby**

A developer at a terminal is supervising a Claude Managed Agents (beta) run when a tool call stops for approval. The program's own helper, here named `approve`, gathers the decision; it is not part of the Ruby SDK, and a rule of your own can take the person's place. With nobody watching, the answer should be a denial, and approving all paused calls wholesale is never acceptable. The decision reaches the session, without leaving the loop, as a `user.tool_confirmation` event.

```ruby
if event.evaluated_permission == :ask
  verdict = approve(event) ? "allow" : "deny"
  client.beta.sessions.events.send_(
    session.id,
    events: [{type: "user.tool_confirmation", tool_use_id: event.id, result: verdict}]
  )
end
```